When an agent's domain is verifiable, the order of work matters: the checking comes before the tuning. A reference corpus is generated, the agent's output is compared with it, fixes are made, and the process runs again. That cycle depends on a verification harness, which should exist before the agent starts tuning against it. This harness-first approach is one of the best practices offered by the Warp team, builders of self-improving agents on the Claude Platform.